An agent that gathers its inputs through repeated tool calls cannot run that loop inside a Claude API batch, because each batch request is single-shot. If the application can fetch those inputs ahead of time and include them in one request, the task may become eligible for batch processing and its 50% discount. This flattening works only sometimes, and it is an architecture decision.